Interrupt handlers for Claude Managed Agents (beta) need a step between the interrupt and the next message. Threads in a dynamic workflow run may have tool calls, such as a custom tool call or a confirmation, that the client has not yet answered. Each one should get its answer before any `user.message` goes out. Skipping the step risks a 400, although sessions that use async tools usually accept the message. The state behind the rejection is `idle` with `requires_action`.